While auditing the connection between claude.ai and a newsroom's article archive, an engineer finds a trusted certificate entry that matches none of the team's deployments. Nobody remembers creating it, and a colleague suggests deleting it and moving on.

A Claude Enterprise MCP tunnel lists its certificate authorities (CAs) under **Certificates** on the tunnel's page, and an unaccounted entry there calls for up to two steps.

First, the engineer works with an Owner through the procedure named Revoke an unused certificate. It begins by ruling out an innocent explanation: an old CA that one of the installs still serves.

Second, if the CA remains unexplained after that check, the team also follows the procedure for responding to a compromised MCP tunnel. This holds even if the Owner has already revoked the CA. The holder of an active setup token can add a CA, and revoking that token doesn't remove it.